**`"MyService"`: your `ActivitySource` name needs its own subscription**

`"MyService"` in `new ActivitySource("MyService")` is the name of an application's own OpenTelemetry span source in C#. When spans from that source wrap Anthropic C# SDK calls, the same name must be added to the tracer provider with `AddSource`. It goes next to `com.anthropic.sdk.csharp*`, the name that covers the SDK's spans, so the provider has both.

```csharp
using var tracerProvider = Sdk.CreateTracerProviderBuilder()
    .AddSource("com.anthropic.sdk.csharp*")
    .AddSource("MyService")
    .AddConsoleExporter()
    .Build();
```